An operations lead at a naming agency is writing an internal guide for staff who will research trademarks in Claude. She needs the exact names of everything the add-on provides, spelled correctly, so that colleagues recognize them.

The Clarivate IPOne CompuMark Trademarks plugin, listed in the Claude marketplace on claude.com, shows nine tools. Each name starts with the prefix `ip-one___`, which ends in three underscores:

```
ip-one___trademark-content
ip-one___trademark-count
ip-one___trademark-fulltext
ip-one___trademark-goods
ip-one___trademark-knockout-search
ip-one___trademark-search-field-names
ip-one___trademark-search-field-operators
ip-one___trademark-search-register-office-codes
ip-one___trademark-search
```

Her guide should copy the full prefixed form, for example `ip-one___trademark-search`. Four names begin with that same string: the search tool itself and the three ending in `field-names`, `field-operators`, and `register-office-codes`. A separate tool, `ip-one___trademark-knockout-search`, also has "search" in its name.